context7 and Playwright MCP account for three rows of the detection-pattern table in the claude-automation-recommender skill (claude-code-setup plugin, anthropics/claude-plugins-official). The table pairs things to look for in a codebase with a Model Context Protocol (MCP) server. context7, which supplies up-to-date library documentation, is suggested by popular npm packages, and also by `@anthropic-ai/sdk`, where the table specifies context7 for Anthropic docs. Playwright MCP, used for browser automation, testing and screenshots, is suggested by React, Vue or Next.js.